**Q: I only get 100 projects back. Do I pass `page=2` for the rest?**

No, `page` isn't a page number. On the beta Claude API endpoint Get Project Usage (`GET /v1/organizations/analytics/projects`, Claude Enterprise plan, `read:analytics` scope), `page` is an opaque cursor: copy the value of `next_page` from the previous response and send it unchanged. When `next_page` is null, there are no more results. The 100 you're seeing is the default for `limit`, the number of results per page, which accepts 1 to 1000. In the example, `$NEXT_PAGE` holds the previous `next_page` value.

```bash
curl -G https://api.anthropic.com/v1/organizations/analytics/projects \
    -d 'limit=1000' \
    --data-urlencode "page=$NEXT_PAGE" \
    -H 'anthropic-version: 2026-10-21' \
    -H "Authorization: Bearer $ANTHROPIC_API_KEY"
```